**Q: What does an MCP server do when it gets halfway through a request and realizes it needs something from the client?**

It answers the request with an `InputRequiredResult`. This is the Multi Round-Trip Requests pattern in revision 2026-07-28 of the Model Context Protocol (MCP) specification, and it applies when a server needs client input to complete a request. The kinds of input are sampling, elicitation, and roots.

The `InputRequiredResult` tells the client what is needed, and the client then retries the request with the matching `inputResponses`. The server doesn't send a request of its own to collect the input, since servers MUST NOT initiate JSON-RPC requests in this revision. The retry from the client is what delivers it.